Suppose Claude searched a tool catalog through the Claude API, found `get_weather`, and called it. The developer runs `get_weather` and puts its output in a `tool_result` inside a user message. Nothing is trimmed from the preceding assistant turn: both the `server_tool_use` and `tool_search_tool_result` blocks are replayed exactly as received. The `tools` array stays identical too, so all deferred definitions (those loaded only on discovery) are resent alongside the search tool. These are the follow-up request rules for the tool search tool.